**Choosing between `admin`, `developer`, and `user` in self-hosted Claude Managed Agents**

A self-hosted Claude Managed Agents server starts with one shared credential, the server API key. After single sign-on is configured, people and services can also authenticate with tokens from an OpenID Connect (OIDC) identity provider, and the groups in each token decide the caller's role. The shared key stays valid with administrator power. Three questions settle which role a group should receive.

**Does the group need to manage environments or reach everyone's resources?** Among the roles, only `admin` creates, changes, and deletes environments and creates their keys. It also sees and changes all agents, skills, sessions, vaults, and memory stores. The other two roles are confined to what the caller created, although they can still list environments, read them, and run sessions in them. Running sessions is therefore no reason to grant `admin`.

**Is the group trusted with every user's MCP tokens?** An administrator can start a session that uses any user's vault. If that trust is missing, the group should not hold `admin`. When it does qualify, map the role to its exact group name, such as `cma-admins`, and not to a pattern.

**Should its members choose forwarded metadata values?** Resource access is identical for `developer` and `user`. They diverge if the server forwards session metadata to other services in request headers or agent tokens. A `developer` may set the forwarded keys to any value, whereas a `user` who sets one receives a `403` error. The receiving services might rely on those values, so reserve `developer` for people trusted to pick them.

Everyone who passes none of these tests gets `user`.